Lead nomination in the Model Context Protocol (MCP) Governance Working Group begins when a seat opens, which happens when the interim term ends, a Lead steps down, or the group agrees to add a seat. Any WG (Working Group) Member can then put themselves forward or be nominated by a fellow WG Member. Each candidate has to satisfy the Lead requirements set out in MCP's Working and Interest Groups documentation. The group's leadership must also keep the sponsorship of at least two Core Maintainers or one Lead Maintainer.